An operations analyst is writing a nightly export that copies every saved document, text included, out of a Claude API memory store. The store has several hundred entries, and each page of results she gets back contains no more than 20, even though she asked for a larger page.

The cap comes from requesting the text. In the Claude API's memory stores (beta), a memory is a text document at a path, and the `view` query parameter controls whether its `content` appears in responses. On list endpoints, `view=full` populates `content` and also caps `limit` at 20, so such a list returns at most 20 items per page.

Her export therefore has to work through the pages 20 items at a time. For jobs that only need paths, sizes and hashes, she can leave the list default, `view=basic`, which returns `content` as `null` while keeping `content_size_bytes` and `content_sha256` filled in.